Code that reads a session's `status` field (`Status` in C# and Go) on a self-hosted Claude Managed Agents server should handle an object as well as a string. During the time that open sessions report an object, attempts to start a new session, send a message, or confirm a tool call for their agent fail with `400`. Both behaviors occur while the agent is paused.